Unparseable flags, an unreadable environment secret, or a base directory that can't be created or written are among the causes that make a runner in a Claude Code self-hosted environment print a line starting with `error:`, followed by a pointer to `--help`. Most reasons a runner can't start are reported in a different form, a line containing `[runner:fatal]`. In both forms the runner states the reason and then exits, so search for both markers. The feature, which runs cloud sessions in your network, is a public beta for Team and Enterprise plans.